Step 5 (CRM) of the prospect-intake skill, part of Anthropic's Claude for Financial Advisors plugin, files the intake in the advisor's CRM. Claude is told to show the advisor one summary of the planned action. That action is either attaching the Prospect Summary (A), Analyst Handoff (B) and What-to-Expect Memo (C) to the existing contact or opportunity already confirmed, or creating a new contact and attaching them there. The advisor gives a single confirmation for the whole batch, not a separate approval per document. With more than one CRM connected, Claude uses the one the advisor named as book of record.